Drafting an announcement to staff, the Primary Owner of a regional theater's Claude Enterprise organization needs two answers: how to know the Google Cloud KMS key was accepted, and which data it covers.

Clicking **Add** for a customer-managed encryption key (CMEK) on Claude Enterprise starts a check that may run as long as 30 seconds. It ends with one of two messages. **Encryption key configured.** signals success, and she clicks **Done**. **The encryption key couldn't be added.** signals a problem whose cause she has to find before trying again.

Coverage starts at success: the key protects data written from that moment forward. Her announcement should say so, and should also tell users which features changed, because adding the key turns off or alters some features for everyone. An added key stays, with no way to remove or replace it.